Months ago, a freelance translator pasted her provider's API key into the desktop app's setup window on her Linux machine. She now wants to know where it was saved and whether it is encrypted.

Claude Desktop on third-party (3P) stores API keys saved in the in-app configuration window in the `configLibrary/` files. With Claude Desktop 4.4212.0 or later, the keys are encrypted with the operating system's secure storage where the app can use it: Keychain on macOS, DPAPI on Windows, and GNOME Keyring or KWallet on Linux. If she saved the key with an earlier version, she doesn't need to retype it to get encryption. Version 4.4212.0 or later encrypts such a key at the next launch where secure storage is available, which for her means GNOME Keyring or KWallet.